**I'm new to Anthropic's financial-services repo. If the Pitch Agent's ib-check-deck skill follows its report template, what will the document look like from top to bottom?**

The title line carries the name of the deck, in the form "Deck Check Report: [Presentation Name]". Five sections follow in a fixed order, with the three issue sections running from most to least severe and a checklist at the end. These are the headings from the template in `references/report-format.md`, in the anthropics/financial-services repository, with the contents of each section left out:

```markdown
# Deck Check Report: [Presentation Name]

## Summary

## Critical Issues

## Important Issues

## Minor Issues

## Final Checklist
```